**Do we hand-build the bucket and permissions for EFS, or does Anthropic supply something? And who finishes the job?**

The Claude Console supplies a setup file for Enterprise Frontier Safeguards (EFS, in beta on Claude Platform). Your cloud admin runs it, for either Amazon S3 or Google Cloud Storage. The file creates the bucket, creates a key, and gives Anthropic access.

The work then passes to someone with the Organization Admin role. In the Claude Console, that person connects the bucket and turns on EFS for each workspace that should use it. Running the setup file alone therefore doesn't enable EFS on a workspace, so schedule time with both roles.